A bike shop's agent can check stock through a lookup that runs in the shop's own backend. The developer gets the count from the database and pastes it into the chat as if the customer had typed it, leaving nothing that ties the answer to the lookup call.

In Claude Managed Agents (beta, header `managed-agents-2026-04-01`), the result of a custom tool goes back to the session as a `user.custom_tool_result` event:

```json
{
  "type": "user.custom_tool_result",
  "custom_tool_use_id": "sevt_abc123",
  "content": [{ "type": "text", "text": "4 in stock" }],
  "is_error": false
}
```

The `custom_tool_use_id` names the tool call being answered, `content` is an array of blocks holding the result, and `is_error` flags whether the result is an error. The event is placed in the `events` array of a SendEvents request. It cannot go in `initial_events` at session creation, which accepts no tool-result kinds.